**Worked example: a budget check across 20 employees**

The task is to find which of 20 employees exceeded their spending limits. Traditional tool use handles it with 20 model round trips and drags thousands of expense line items into the context window. Programmatic tool calling, in which Claude writes Python that calls your tools in a sandboxed code execution container, does it with one script.

Assume your application defines a `query_database` tool that allows a code execution caller and returns JSON rows. Claude's code sees that tool as an async Python function. In the sketch below, `queries` maps each employee to a SQL string, `limits` maps each employee to a budget, and each row has an `amount` column in your own schema.

```python
results = await asyncio.gather(
    *[query_database({"sql": sql}) for sql in queries.values()]
)
for name, text in zip(queries, results):
    total = sum(row["amount"] for row in json.loads(text))
    if total > limits[name]:
        print(name, total)
```

Top-level `await` waits for the calls, and `asyncio.gather` runs the 20 lookups in parallel. Your application supplies the tool results. The line items stay out of Claude's context, and Claude gets the final output when the code has finished. Hundreds of kilobytes shrink to a few lines naming only those over budget.

The script touches all three situations where the feature is especially useful. It aggregates a large volume of data before anything reaches context. It makes many calls without sampling Claude between them, which also holds for calls made serially or in a loop. It branches on an intermediate result with the `if` test. Fewer round trips mean lower latency, and early filtering means fewer tokens.